A custom role with the **Claude Tag Admin** permission doesn't by itself let its holder choose who sets up Claude in a given Slack channel. On the Enterprise plan, that ability needs a second setting in the role: **Identity & Access** at **Can manage**. With both in place, the Claude Tag admin joins Owners in being able to add and remove Claude Tag channel managers.